**Where does admin-managed config go for Claude Desktop on Linux? Can I drop a managed file in each user's home directory?**

No. On Linux, Claude Desktop on third-party (3P) has exactly one managed source, the JSON file `/etc/claude-desktop/managed-settings.json`. A per-user managed location doesn't exist there, unlike macOS and Windows, which each have a machine location and a user location.

Configuration for an individual Linux user goes through the in-app configuration window (**Developer → Configure Third-Party Inference…**). That window writes to the local directory `~/.config/Claude-3p/configLibrary/`. Keep in mind that when the managed file sets any key other than the app-behavior keys, the managed configuration takes effect and locally written values are ignored.